**`screenshot`, `left_click` and `type`: what each sample handler returns**

`screenshot`, `left_click` and `type` are members of Claude Platform's computer use toolset (`computer_toolset_20260801`), and their sample Python handlers return two kinds of value. The screenshot handler returns a list containing an image block. The other two return short strings:

```python
def click(coordinate=None):
    if coordinate is None:
        return "clicked at current cursor"
    x, y = coordinate
    return f"clicked at ({x}, {y})"


def type_text(text):
    return f"typed: {text}"
```

A `tool_result` accepts either kind as its `content` with no conversion.